An "incomplete type is not allowed" error in Zoom Windows SDK renderer code comes from a class that has been declared but not defined. As the Zoom plugin for Claude explains in "Common Build Errors and Solutions", `rawdata/rawdata_renderer_interface.h` merely forward-declares the class, while the complete definition sits in a separate header, `zoom_sdk_raw_data_def.h`. The other form of the error names the class outright:

```
Error: use of undefined type 'YUVRawDataI420'
```